The `queue_agent` and `queue_team` resources appear in the Queues table of the Zoom plugin's granular OAuth scopes reference for Zoom Contact Center. On `queue_agent`, the write action assigns agents, update updates an agent and delete unassigns one, while listing agents uses `contact_center:read:list_queue_agents:admin`. On `queue_team`, `contact_center:write:queue_team:admin` assigns teams, and `contact_center:delete:queue_team:admin` unassigns either one team or multiple teams.